**Q: Our tickets live in Jira and I keep pasting them into Claude Code by hand. Is there a proper way to connect the two?**

The mechanism for this is MCP, the Model Context Protocol. It is an open standard for plugging external systems into Claude as tools, meaning capabilities that Claude can invoke. Jira is one such system, as are GitHub, databases and internal APIs.

The condition is that MCP servers have been configured. If your team has set them up, Claude can query those systems and act on them directly, which removes the need to paste ticket text into the prompt. Inside Claude Code, the `/mcp` command manages your MCP server connections and their authentication.